The Tunnels API, part of the Claude API, is in research preview. Two conditions come with that status. First, each request must include this header:

```
anthropic-beta: mcp-tunnels-2026-06-22
```

Second, the API may change without a deprecation period. Both conditions apply to calls such as Rotate Tunnel Token (`POST /v1/tunnels/{tunnel_id}/rotate_token`), the endpoint that issues a fresh connector token for a tunnel.